**Briefing: the S&P Global tear-sheet skill**

*What it is.* The tear-sheet skill, titled "Financial Tear Sheet Generator," belongs to the partner-built S&P Global plugin in Anthropic's anthropics/financial-services repository on GitHub. A tear sheet is a concise document that summarizes one company. The skill pulls live S&P Capital IQ data through the Kensho LLM-ready API MCP server and formats the result as a professional Word document tailored to a particular audience.

*Who it serves.* Four audiences are supported: equity research, investment banking/M&A, corporate development, and sales/business development. The subject company may be public or private. When a user gives no audience, the skill instructs Claude to ask for one.

*When it applies.* The skill's description lists the requests that should activate it: a tear sheet, company one-pager, company profile, fact sheet, company snapshot or company overview document, especially when a specific company name or ticker is mentioned. Equity research summaries, M&A company profiles, corporate development target profiles, sales/BD meeting prep documents and any concise single-company financial summary also qualify.

*What stays constant.* Every page of every tear sheet carries the same two centered footer lines, set in 7pt italic in the color #666666:

- "Data: S&P Capital IQ via Kensho | Analysis: AI-generated | [Month Day, Year]"
- "For informational purposes only. Not investment advice."

These lines belong in the actual document footer rather than in the body text, and their wording must be identical across all audience types for the same company.

*Caution.* The plugin's README says that generated outputs and data are not guaranteed to be correct and that LLM outputs should always be verified.